An admin tool at a marketing agency loops over Bundles to refresh Claude's plugins and retire old credentials. On one Bundle the plugin edit returns `400`, even when the list is unchanged.

The code in `error.details.error_code` is `bundle_attachment_not_supported`, from the Claude Tag API, a beta for Claude Enterprise organizations only. It means the Bundle has an attachment that the API doesn't support editing. Examples include:

- the organization
- an environment
- a member's account
- a project
- a member's one-to-one chat with Claude
- an Enterprise Grid as a whole

With such an attachment, the API refuses even a request that would change nothing. One operation remains open: you can still delete the Bundle's credentials with the API. The agency's tool can keep its credential cleanup step for this Bundle and send the plugin edit, along with any other change, to someone working in claude.ai.